**`active`, `aud` and `exp` in an introspection response (MCP)**

These three fields decide whether a Model Context Protocol (MCP) server accepts a token it checked through token introspection (RFC 7662). The token is rejected unless all of them pass:

| Field | Requirement |
| - | - |
| `active` | Must be `true`. |
| `aud` | Must be present and contain the expected audience, usually the server's URL. |
| `exp` | Must be in the future. |

RFC 7662 treats `aud`, `scope` and `exp` as optional. Confirm that the authorization server returns them and enable any it leaves out. A response with no `aud` or no `exp` means the token is rejected.